To choose which parts of Zoom's ready-made video interface appear in a session, a developer sets `enable` to `true` or `false` per feature. Two of them, `recording` and `caption`, require a paid plan. The others shown are `preview` for the pre-join device check, `video`, `audio`, `share`, `chat`, `users`, `settings`, `virtualBackground` and `theme`. These switches sit in the `featuresOptions` object of the Zoom Video SDK UI Toolkit's session config, as the Zoom plugin in Anthropic's knowledge-work-plugins repository documents in its pre-built video UI guide.

```javascript
const config = {
  // ... other config
  featuresOptions: {
    audio: { enable: true },
    share: { enable: true },
    chat: { enable: true },
    users: { enable: true },
    settings: { enable: true }
  }
};
```